A new hire at Alter Domus is stuck on a reconciliation and unsure which procedure applies, and the colleague who would know is busy. The place to ask is DomusAI, the fund administrator's internal AI assistant, built with Claude. Every employee can use DomusAI to search the company's trusted knowledge, draft and review documents, and get answers to policy, reconciliation and process questions. It works against employees' own documents and stays inside the guardrails of the company's AI platform. Anthropic's case study reported that DomusAI reached 95% of Alter Domus employees, 51% of them daily, and described that as the kind of adoption that only happens when a tool is faster than asking a colleague.